**Q: We're building a phone front end on the TypeScript Agent SDK, and our command menu shows things like `exit` that make no sense on mobile. Is there a list of those? I assume the SDK can't even send them.**

There is a list, but the assumption is wrong. The init message, `SDKSystemMessage`, has a `terminal_slash_commands` field naming the entries of `slash_commands` whose interface is tied to the local terminal, `exit` being one example. You can still send them like any other slash command. The field is there so that a remote or mobile client can leave them out of its menus.

```typescript
if (message.type === "system" && message.subtype === "init") {
  const hidden = message.terminal_slash_commands ?? [];
  const menu = message.slash_commands.filter((c) => !hidden.includes(c));
}
```

The field appears only when the list is non-empty, and it requires Agent SDK v0.3.229 or later.